Letting every team ship its own agent under a central orchestrator looks simple, but Anthropic says it brings immediate complexity. Details go missing as agents exchange context, and multi-agent structure adds latency. Companies accumulate hundreds of overlapping, ownerless subagents without enforced standards. Each team's evals are tuned to its own subtask, nobody maintains the full set, and leaders act on watered-down scores. Sentences added by every team give the system prompt conflicting rules and an inconsistent voice, which Anthropic's article on folding subagents into the main agent loop calls the "Frankenprompt."